The user's decision about privilege screening is written into the header of the chronology. A choice that documents are mixed or unscreened (B), or that the run should stop for screening (C), comes with a short rationale, a requirement stated only for those two. The header line takes the shape `privilege_posture: A-cleared | B-mixed | C-aborted`, where A means everything was already cleared. Anthropic's `/chronology` skill, in the claude-for-legal repository's litigation-legal plugin, sets this recording rule.